On Monday morning, embedded firmware engineer Aliyu starts Claude Code and sees a startup message about two different ways of signing in. He was already signed in to claude.ai and recently added his company's proxy credential, so he isn't sure which one is in use.

The message is Claude Code's auth-conflict warning, which names two credential sources. Aliyu decides which credential he wants, here the one for his organization's LLM gateway (the proxy between Claude Code and the model provider), and follows the step that the warning lists for it. He then runs `/status` to confirm which credential source is active. An `Auth token` or `API key` line naming his variable, `ANTHROPIC_AUTH_TOKEN` or `ANTHROPIC_API_KEY`, shows that the gateway credential is the active one.